**Why listed memory versions show `content: null`**

A listed memory version can report a path such as `/preferences/formatting.md`, a size in bytes and a SHA-256 digest while its `content` is `null`. That combination means the version is neither redacted nor deleted and its text was simply left out of the response. It happens when a call to the Claude API's beta List Memory Versions endpoint has no `view` parameter, since list operations fall back to the `basic` view. Setting `view=full` includes the text, with at most 20 versions per page.